**Analytics cookies on Anthropic websites**

Analytics cookies enhance the performance of Anthropic's Services, although Anthropic does not need them to deliver those Services. They are used, for example, to analyze website traffic or performance, and to understand how a visitor interacts with the website or the Services. Enabling global privacy controls in the browser is one way a visitor can control how and when their personal data is shared or used.